**Q: I'm new to managing Claude Desktop. Does Code use the computer's own ssh or something bundled? I'd like every host to behave the same way.**

It can use either one. In Claude Desktop on 3P, the `sshTransport` key ("SSH connection engine", an enum available since version 1.52386.0) decides whether Code connects with the OpenSSH `ssh` program on the device or with the app's built-in SSH library. It takes `auto`, `system-openssh` or `builtin`.

Leaving it unset or choosing `auto` normally means OpenSSH. There is an exception on Windows devices: a host that was already reached with the built-in library stays on that library. To use one engine on every host, set `system-openssh` or `builtin` explicitly.